**Receiving Claude Code tool approval prompts on a phone**

Tool approval prompts from Claude Code can be forwarded to a phone by a channel server, provided that server declares the permission capability. This feature, the `--channels` permission relay, shipped in version 2.1.81 on March 20, 2026, one release after `--channels` launched as a research preview. A restriction followed on March 25, 2026: in version 2.1.83, sessions with `--channels` active had `AskUserQuestion` and the plan-mode tools disabled.